A quarry's weighbridge software runs on a 1920x1200 monitor, and the developer automating it with Claude Opus 4.6 wants one number that says how far to shrink each capture. (Claude Opus 4.6 supports computer use only through the `computer_20251124` tool version, which requires a beta header.)

Models earlier than Claude Opus 4.7 accept up to 1,568 pixels on the long edge and approximately 1.15 megapixels in total. In Python, compute a ratio for each limit and keep the smallest, capped at `1.0` so that small screens aren't enlarged:

```python
import math

def get_scale_factor(width, height):
    long_edge = max(width, height)
    total_pixels = width * height
    long_edge_scale = 1568 / long_edge
    total_pixels_scale = math.sqrt(1_150_000 / total_pixels)
    return min(1.0, long_edge_scale, total_pixels_scale)
```

For this monitor the edge ratio is about 0.817 and the pixel ratio about 0.706, so the pixel total decides the size: 1356x847.